AWS Marketplace billing paired with a service that Anthropic operates describes one specific offering: Claude Platform on AWS. A team that wants AWS-managed infrastructure instead, where Anthropic personnel have no access to the inference infrastructure, is describing a different one. That is Claude in Amazon Bedrock, which exposes the Messages API at `/anthropic/v1/messages` on the `bedrock-mantle` endpoint.